A company write-up that once took 8 hours was done in 20 minutes, and financial spreads that required 8+ hours were finished in 1 hour. Anthropic's case study reports these two reductions for customers of Crunched, the AI Excel analyst used in finance and consulting, and ties them to Claude Sonnet 4.5. They appear alongside the broader customer-reported figure of over 50% time saved on Excel modeling tasks.